**Following a library submission to its outcome**

To find out how a skill or plugin submission to the organization library was decided, and whether a reviewer was the one who decided, query Anthropic's Compliance API at `GET /v1/compliance/activities` for a second record. The original `org_library_submission_created` activity describes the submission, while any decision is logged as a separate activity of type `org_library_submission_resolved`. Matching the two is done through the identifier they share, `library_submission_id`.

```
GET /v1/compliance/activities?activity_types[]=org_library_submission_resolved
```